A museum archivist has a large cataloguing job to hand to an AI assistant and an afternoon of meetings ahead. He cannot sit at the screen the whole time, and he wants to know whether the job can carry on while he is away from his desk.

Claude Cowork supports what Anthropic's product guide calls long-running work: it works on a task for as long as it takes. The guide attaches one instruction for the user: "Keep the app open and come back to finished work." The app in question is the Claude desktop app, where Claude Cowork runs. So the archivist gives Claude Cowork the task, leaves the app open while he attends his meetings, and returns afterward to the finished work.